**I've written a few Claude Code skills already. Can a skill approve certain tools ahead of time, and is that taught anywhere?**

It can. The setting you want is `allowed-tools`, which a Claude Code skill uses to pre-approve tools. A skill here means guidance written in a SKILL.md file that Claude Code reads automatically when a request matches. Anthropic's Claude Academy teaches the setting in the course "Introduction to agent skills", where pre-approving tools with `allowed-tools` is listed in the same learning goal as writing effective skill descriptions. The course has 6 lessons and takes about 1 hour.